**I heard the "Ship your first Managed Agent" workshop at Code w/ Claude 2026 was mostly a conceptual talk, with no real building. Is that right?**

No, it was described as a build session. According to its description, attendees would build and ship a working incident-investigator agent on Anthropic's Managed Agents platform. The listed steps were to define three things, an Agent, an Environment, and a Session, then to stream events and wire up custom tools. The description said that all of this would be done in six functions. Concepts did have a place, since attendees were also promised the mental model for the server-side loop, but the core task of the workshop was producing the incident-investigator agent itself.